The sole infrastructure engineer at a podcast-editing service keeps scattered notes about a coming Google Kubernetes Engine (GKE) upgrade. He wants one ordered runbook for his self-hosted Claude Managed Agents install, because GKE's automatic upgrades replace the Agent Sandbox add-on's `v1alpha1` API with `v1beta1`.

The move to `v1beta1` has six steps, done in this order:

1. Get GKE to serve both APIs.
2. Edit each sandbox values file (`cma-values.yaml`).
3. Switch each environment by deleting warm pools, upgrading the chart, and restarting deployments.
4. Store every object as `v1beta1`.
5. Record `v1beta1` as the only stored version.
6. Update owner references.

Afterward, he checks the migration. The steps differ in scope: 2, 3 and 6 are repeated per environment, step 4 covers the whole cluster, and step 5 runs once for the cluster. Step 4 must finish before step 5, because Kubernetes doesn't check that it did.